A newsroom's developer removes an old data center from the addresses allowed to reach Claude and gets a successful response. Two minutes later, a transcript-summarizing service in that data center still works, and she wonders whether the change failed.

A delay is expected. Changes made through the Admin API's IP allowlist endpoint, `POST /v1/organizations/ip_allowlist` (beta, header `anthropic-beta: admin-ip-allowlist-2026-10-22`), can take up to 15 minutes to reach traffic, and that includes removals. In Claude Enterprise, some connections take longer than that.

The delay also means that a range dropped by mistake may not cause trouble right away. After a change, she should watch her applications for 403 responses and add any address that she missed. Adding one means reading the list again and sending the full set of ranges with the current `ip_ranges_version`.